Three blues, one grey and white are all the fill colors a populated financial model gets by default, with greens, yellows, oranges and multiple accent colors excluded. Two things override that choice: an instruction from the user, or a template that already carries its own color scheme. This restrained blue/grey default belongs to the 3-statement-model skill, which Anthropic publishes in the anthropics/financial-services repository for completing Income Statement, Balance Sheet and Cash Flow templates.